**`ping` stream events with `includePartialMessages`**

`ping` stream events keep reaching a TypeScript Agent SDK host that sets `includePartialMessages` while a gateway behind `ANTHROPIC_BASE_URL` holds a response open with keep-alive pings. During that time Claude Code's stream watchdog, which aborts requests whose body stops streaming, is waiting the response out. The host should treat these frames as a sign of liveness and avoid timing the session out on silence. Before Claude Code v2.1.257, the frames stopped 5 minutes after the last real stream event.